**A checklist for a first reasoning agent**

Before writing any code for a farm's irrigation advisor, which looks up soil and weather records, a developer asks what the loop has to get right once reasoning is turned on.

Every Claude API agent that uses thinking needs three habits, described here for the Python SDK and `claude-opus-5-6` with adaptive thinking.

1. Read content blocks by type. Branch on `block.type` for `thinking`, `tool_use` and `text`, because a response may have no thinking block.
2. Send each response back whole with `messages.append({"role": "assistant", "content": response.content})`. A loop that edits or rebuilds thinking blocks gets a 400 error.
3. Only add to the history. Preserved thinking ties each thinking block to what came before it, so tool results and new questions go at the end of `messages`.